Charges for extra usage that Claude has already billed stay charged after someone clicks "Reset for free," and the account's usage credit balance reads the same as before. What the click returns is usage under the five-hour, weekly or Fable type of offer shown. That offer, given occasionally to eligible plans, is a limit reset, and it doesn't work as a refund.